A yoga studio owner complains that online classes created by her booking script land at the wrong hour. The developer looks at the start time being sent and notices one letter at the end.

That letter decides how Zoom reads the time. The Zoom plugin's `build-zoom-rest-api-app` skill (anthropics/knowledge-work-plugins) distinguishes two formats in the Zoom REST API. `yyyy-MM-ddTHH:mm:ssZ`, with the `Z` suffix, is UTC time. `yyyy-MM-ddTHH:mm:ss`, with no `Z`, is local time and uses the `timezone` field.

So `"start_time": "2025-03-15T10:00:00Z"` means 10:00 UTC, not 10:00 at the studio. To schedule in local time, the developer drops the `Z` and relies on `timezone`.

One exception applies: some Zoom report APIs accept only UTC, so the skill says to check the API reference for each endpoint.